`archived_at` is the response field to check after calling Add Project Tag Value, a beta organization endpoint of the Claude API:

`POST /v1/organizations/apps/project_tag_keys/{project_tag_key_id}/values`

This endpoint adds a value to a project tag key's list. If the value is already on the list and is archived, the call leaves it archived. Because adding the value again does not restore it, callers should read `archived_at` in the response.